**Q: Changing the repos on a Claude Tag bundle from TypeScript. Which call?**

Use `update` on the beta resource `client.beta.organization.claudeTag.bundles.repositories` in the Anthropic TypeScript SDK. It sends POST /v1/organizations/claude_tag/bundles/{bundle_id}/repositories. To read the bundle's repositories, call `retrieve`, which sends GET to the same path.

```ts
const { repositories } = client.beta.organization.claudeTag.bundles;

const before = await repositories.retrieve(bundleID, { ...params });
const after = await repositories.update(bundleID, { ...params });
```

Each method takes `bundleID` as its first argument, followed by the request parameters (`params` here), and each returns `BetaClaudeTagBundleRepositories`. Those are the only two methods on `repositories`, so it has no `create`, `list` or `delete`.